Lena is checking how her newly hosted MCP server looks to outside clients. Watching her browser's developer tools, she notices that one check is sent straight from the page to her host, while other lookups go through the local backend. She wonders whether something is misconfigured.

In MCP Inspector v2 this is intended. The web client sends Server Card and AI Catalog requests through its backend, where they pass the same destination guard that protects OAuth traffic. That guard allows only `http` and `https` and refuses link-local and cloud metadata addresses.

The one exception is the **CORS (this browser)** probe among the hosting checks. The page sends that probe itself, because its purpose is to test the browser's own CORS policy against the host.

Lena should also know where the guard stops: it never covers the MCP endpoint she configured.